Anthropic's `<frontend_aesthetics>` prompt, a roughly 400-token set of design instructions for Claude published on November 12, 2025, has one item on color and theme. It asks for a cohesive look, CSS variables to keep it consistent, and inspiration from IDE themes and cultural aesthetics. The item reads:

```
- Color & Theme: Commit to a cohesive aesthetic. Use CSS variables for consistency. Dominant colors with sharp accents outperform timid, evenly-distributed palettes. Draw from IDE themes and cultural aesthetics for inspiration.
```